While setting up a deployment script, Tomás had Claude Code print his environment variables to find a typo. Now a colleague wants to follow the whole fix, and Tomás assumes a link would show only the messages typed back and forth.

A shared Claude Code cloud or Remote Control session shows much more than that. Recipients see the conversation so far together with Claude's tool calls and results. That covers his prompts, images he added, the names of files he attached, and Claude's replies and thinking. It also covers the contents of files Claude read, wrote or edited, and every command that he or Claude ran, with its output.

Keys or tokens that appear in a message, a file or command output are visible too. If a token showed up in Tomás's printed variables, anyone opening the link could read it, so that session should stay **Private**.